**Q: My instinct, when the model misses guidance in our Claude app's files, is to repeat it in a few more places. Good idea during an eval hill-climb?**

A: Not when the guidance is already there. In the Claude API eval hill-climbing workflow (`/claude-api hillclimb`), content that exists in the artifact being tuned but that the model doesn't reach is a structural failure, and adding more of the unreached content is the move to avoid. The fix is to reorganize what you have:

- Consolidate duplicated facts into one table.
- Split a monolith file.
- Fix the routing that should lead the model to the content.

Repeating the guidance creates the duplication that the first item removes. Adding content suits a different bucket, the artifact gap, where the model never had the fact at all.